**My script closes the stream and emails the report at the first `session.status_idle` from Claude Managed Agents. Some reports go out half done. What am I missing?**

Idle means the agent stopped and awaits input, which covers more than finished work. It may be waiting for a `user.message`. It may also be blocked until you approve or deny a tool call with `user.tool_confirmation`, blocked until you supply a `user.custom_tool_result`, or paused because the session reached its budget cap. Inspect the event's `stop_reason` before sending anything: `requires_action` means that a tool event is pending.

The opposite gap exists too. With async tools, a call can be waiting on your client without any idle event being sent, so idle events alone won't reveal every call that needs an answer.